A freelance web designer tidied her Claude Code shortcut file to make it easier to read, and afterwards one shortcut stopped responding. The entry in `~/.claude/keybindings.json` now has the key string `"ctrl+ k"`.

The space after the plus sign is the cause. In Claude Code's keystroke syntax, spaces separate the steps of a chord, which is a sequence of keystrokes such as `ctrl+k ctrl+s`. Claude Code therefore reads `ctrl+ k` as a chord of `ctrl+` followed by `k`. No keypress matches `ctrl+` on its own, so the binding never fires.

The fix is to remove the space:

```text
ctrl+ k    read as a chord, never fires
ctrl+k     Ctrl + K
```

Claude Code writes a warning to the debug log for a space next to `+` in a key string, and starting it with `--debug` shows the details.